Sent to a Claude Managed Agents session, `user.interrupt` interrupts the agent while it is running. It is a separate event type from `user.message`, which is the one for passing along an ordinary user message. An application delivers either event through `POST /v1/sessions/{id}/events`, choosing the type according to whether it wants to halt the current run or send what the user said.